A developer named Ifeoma returns from leave and finds that a skill her team used on the Claude Platform is gone. She asks her admin whether deletions like this leave any trace.

If the Claude Platform Compliance API was enabled at the time, the deletion falls under "resource activities." Anthropic defines these as user-driven actions that create or modify resource data, and gives creating a file, downloading a file, and deleting a skill as examples.

The category covers actions that may affect data or allow resources to access sensitive information. It excludes direct interactions with the model, so a colleague's exchanges with Claude would not appear there.

Her admin can use an admin API key to query the activity feed endpoint, filtering by the time range of Ifeoma's leave.